**Terse version please: self-hosted Claude Managed Agents, memory store with `read_only` access. Blocked vs. not blocked?**

`read_only` guards against upload, not against changes to the local working copy under `/mnt/memory/`.

Blocked:
- The worker's `write` and `edit` tools refuse paths under the store's directory.
- The worker uploads nothing from that directory.
- The memory store endpoints reject writes to the store made with the session's `secret` (the per-session credential, `Secret` in C# and Go).

Not blocked:
- Commands that the agent runs through the `bash` tool can change local files.
- Custom tools or MCP servers served from the sandbox can too, because they run with the worker's permissions.

Self-hosted sandboxes are in beta.